**I'd like some known-good values to test my MCP client's header encoding against. Are there any?**

SEP-2243, the Final MCP proposal created 2026-02-04 that mirrors tool parameters into `Mcp-Param-{Name}` headers on the Streamable HTTP transport, includes worked examples. Three useful ones:

| Argument | Why | Header sent |
| - | - | - |
| `"us-west1"` | Plain ASCII, no encoding | `Mcp-Param-Region: us-west1` |
| `"Hello, 世界"` | Has non-ASCII characters | `Mcp-Param-Greeting: =?base64?SGVsbG8sIOS4lueVjA==?=` |
| `"line1\nline2"` | Has a newline | `Mcp-Param-Text: =?base64?bGluZTEKbGluZTI=?=` |

The encoded forms are Base64 of the value's UTF-8 representation, placed between the markers `=?base64?` and `?=`. These examples show the design as it was accepted; the current MCP specification is authoritative for today's requirements.